**Q: So auto mode in Claude Code just means no safety checks and my deny rules get ignored, right?**

No on both counts. Auto mode moves the review from you to a separate classifier model, which looks at actions and blocks the ones it judges unsafe. Claude Code approves some actions outright, sends others to that classifier, and still asks you about some. Your explicit ask rules and deny rules keep applying in auto mode, so an action you have denied stays denied and one you marked to ask about still prompts you. Auto mode is the built-in starting permission mode for interactive terminal and VS Code sessions, and an organization that doesn't want it can turn auto mode off.